Andrew McNamara, a Director of Applied AI, is quoted on Anthropic's Claude on Google Cloud page about Sidekick, his company's AI-enabled commerce assistant. He said the combination of Claude and Vertex AI helps the company empower millions of merchants with Sidekick. He added that a lot of merchants the company had talked to say Sidekick "feels like a lifeline for small businesses" and helps them "come out on top."